**A dictionary that holds only one value per name**

At a translation agency, a developer wants one spending report that covers both chat and Claude Code. His HTTP helper stores query parameters in a dictionary, so the second product overwrites the first, and he is about to join the values with commas.

The Claude Enterprise Analytics API, which reports engagement, adoption, and cost data for Claude Enterprise organizations, takes list parameters in bracket notation. The name ends in `[]`, and the whole parameter is repeated once for each value:

```text
products[]=chat&products[]=claude_code
```

His helper therefore needs a structure that allows repeated names, such as a list of pairs in Python:

```python
params = [("products[]", "chat"), ("products[]", "claude_code")]
```

The same helper should attach the `anthropic-version` header, set to one of the available API versions. That header belongs on every request to this API, including each follow-up request for another page.